**Q: Cases and agents in Taktile: view-only through Claude, or editable?**

Both can be changed as well as viewed. The Taktile connector in the Claude marketplace lets you look up and update cases in Taktile's Case Management. It also lets you inspect and update your Taktile Agents, the agents that Taktile's listing says can form part of the logic of an automated decision. The tool list reflects both sides: `case_management__get_case` and `case_management__add_case_comment` work on cases, while `agents__get_agent_version` and `agents__update_agent` work on agents. The connector brings your Taktile workspace into Claude, so these are your own cases and agents.